**Exercise with solution: a console viewer that prints only new agent text (Managed Agents, Java)**

*Task.* Using the Anthropic Java SDK's `client.beta()` namespace, write the loop for a terminal viewer that reattaches to a running Managed Agents session and prints agent messages that arrive from now on, with no repeats from the history. Assume `stream` was already opened with `client.beta().sessions().events().streamStreaming(session.id())` in try-with-resources, and that the SDK is version 3.3.0 or later, which direct iteration of the stream needs.

*Hints.* The session's past events are listed first to build a dedupe set, meaning a set of ids already seen. Live events are then tailed and compared against it. Events come in several variants, and the `id` they share is taken from the raw JSON.

*Solution.*

```java
import com.anthropic.core.JsonValue;
import java.util.HashSet;
import java.util.Map;
import java.util.Optional;

var seenEventIds = new HashSet<String>();
for (var past : client.beta().sessions().events().list(session.id()).autoPager()) {
    Optional<Map<String, JsonValue>> obj = past._json().orElseThrow().asObject();
    seenEventIds.add(obj.orElseThrow().get("id").asStringOrThrow());
}

for (var event : stream) {
    Optional<Map<String, JsonValue>> obj = event._json().orElseThrow().asObject();
    if (!seenEventIds.add(obj.orElseThrow().get("id").asStringOrThrow())) continue;
    if (event.isAgentMessage()) {
        event.asAgentMessage().content().forEach(block -> block.text().ifPresent(textBlock -> System.out.print(textBlock.text())));
    }
}
```

*Marking notes.* The same `_json()` chain serves both listed and streamed events: `asObject()` yields an `Optional<Map<String, JsonValue>>`, and `asStringOrThrow()` turns the `id` entry into a string. A repeated id makes `add` return false, which triggers `continue`. For output, `isAgentMessage()` selects the variant, `content()` supplies the blocks, and `text().ifPresent(...)` prints the ones that hold text. A complete client adds branches that answer paused tool calls and end the loop.